Getting from a client's request to up-to-date Zoom meeting state takes several steps in the Zoom plugin for Claude. The app first obtains an access token through `TokenBroker.getToken()`, its central token cache, and calls `POST /v2/users/{userId}/meetings`. It then persists the meeting along with an idempotency key. When Zoom sends webhooks to the app's ingress, the app verifies the signature and enqueues the event, and a projection worker applies it to meeting state. The plugin's meeting, webhook and OAuth orchestration guide calls this sequence its minimal flow.